Chidi's team has had the same project area in its Claude organization for a long time. He tries to point its retained safety data at the company's own storage and finds that this area can't make the change.

The setting is `safeguards_storage` within `inference_data_privacy`, which decides where data retained by Anthropic's safeguards systems goes. If an existing Workspace can't change to `external`, the solution is to create a new Workspace with that External Storage. Chidi calls Create Workspace in the Claude API's beta organization API:

```http
POST /v1/organizations/workspaces
anthropic-beta: efs-2026-10-01

{
  "name": "Search v2",
  "inference_data_privacy": {
    "safeguards_storage": {"type": "external", "external_storage_id": "estrg_..."}
  }
}
```

He uses an OAuth token or an API key belonging to a user or service account. The data goes to that storage once the attach takes effect.